Activities stay in the Compliance API Activity Feed for 6 years, so a Security posture integration with no recorded start of a completed daily re-read can reach as far into that history as it needs. An integration whose latest recorded start is over a day old counts back 15 days from that start for its next daily re-read. Either lower bound is sent in `created_at.gte`.